**We blew through the spend limit we configured for the Claude API. Do we have to sit it out?**

You don't have to. Raising or removing the limit restores access sooner. Until then, requests fail with HTTP 400 and error type `invalid_request_error`, and the message states when access resumes if you change nothing. Retry logic that watches only for 429 responses won't recognize this condition.

One case looks different. Limits on the Claude Code workspace are checked separately, so Claude Code requests over that workspace's limit can instead receive a 429 that carries a `retry-after` header, which gives the number of seconds to wait.